By default, the metrics and events that Claude Code exports through OpenTelemetry don't carry the name or ID of the machine a session ran on. An organization that wants to identify the machine can add two resource attributes: `host.name`, which frequently includes a person's name, and `host.id`, which identifies the machine in a lasting way. The environment variable that adds them is `OTEL_RESOURCE_INCLUDE_HOST`, set to `1`. People whose machines receive it through managed settings see no notice from Claude Code and need to be informed.

```bash
export OTEL_RESOURCE_INCLUDE_HOST=1   # adds host.name and host.id
```